**Q: I'm new to this plugin. Am I right that the Claude Security attack surface stage hands me patch files and leaves my working copy alone?**

You are. Stage 1 (Default Attack Surface Reduction) of the Claude Security plugin's attack-surface-analysis skill tells Claude to give a concrete patch, not only advice. Each gate, a change that reduces what an attacker can reach in the default configuration without altering default behavior, is delivered as a patch file under the stage's `gates/` directory. The skill is explicit that "the user's checkout is never edited," so the proposed changes sit in those patch files and your code stays as it was.